The URL `https://token.actions.githubusercontent.com` is what goes into `issuer_url`, and `github-actions` is the slug placed in `name`, when Anthropic's example registers an OIDC issuer for workload identity federation:

```json
{"issuer_url": "https://token.actions.githubusercontent.com", "name": "github-actions"}
```

Incoming JWTs are compared against the URL through their `iss` claim, and the match has to be exact. Reusing a slug that already exists in the organization yields a 409. These two values make GitHub Actions a trusted issuer through Create Federation Issuer, the beta Claude API endpoint at `POST /v1/organizations/federation_issuers`.